**`<transcript>` and `<question>` tags for querying a deck narration**

`<transcript>` and `<question>` are the tags in the text-only prompt that the Claude Cookbook uses to ask `claude-sonnet-5-5` questions from a slide deck narration alone, with no PDF attached. The prompt assigns the role of an expert financial analyst, places the narration (Claude's earlier text version of the deck) inside `<transcript>`, and places the query inside `<question>`. The recipe runs this Python code for the Claude API as a sanity check on the narration.

```python
prompt = f"""You are an expert financial analyst analyzing a transcript of Twilio's earnings call.
Here is the transcript:
<transcript>
{narration}
</transcript>
Please answer the following question:
<question>
{question}
</question>"""
messages = [{"role": "user", "content": [{"type": "text", "text": prompt}]}]
```